Configuring Claude's thinking in the Claude Messages API means picking one of four forms: `ThinkingConfigAdaptive`, `ThinkingConfigBetweenTools`, `ThinkingConfigDisabled` or `ThinkingConfigEnabled`. Before choosing, a developer needs to know the target model, because the accepted `type` values vary by model, as does the behavior when `thinking` is left out. These four forms together define the type `ThinkingConfigParam`.